The 2026 State of AI Agents Report, a guide on claude.com, asked organizations which challenges they had encountered so far, or anticipated encountering, in deploying AI agents. Three answers led the totals. Integration with existing systems was cited by 46% of respondents, cost of implementation by 43%, and data access or data quality by 42%. The results appear in the report's chapter "The path forward."